Seeing a bearer credential on a request to `https://api.anthropic.com/v1/organizations/*` doesn't reveal whether the caller used OAuth. Anthropic's Admin API lets an API key travel in either of two headers, and an `org:admin` OAuth token shares one of them. SDK and `ant` CLI releases sending API version `2026-10-21` place the key in that shared header, `authorization: Bearer`. The alternative for an API key is `x-api-key`.